At a regional insurer, support agents begin most Claude chats by typing out what the company does and how replies to customers should sound. Their manager, Olu, circulates a paragraph to paste in, but half the team forgets.

Organization instructions in Claude Enterprise remove the pasting. They are a block of always-on guidance included in members' conversations with Claude, on the surfaces that support it. They suit standing facts and standing instructions: who the organization is and how it's structured, the tone for customer-facing writing, or a rule for every session, such as citing the source document whenever Claude quotes internal material. The insurer can put its company description and reply tone there once, and agents no longer need Olu's paragraph wherever organization instructions are supported.